**My Claude Managed Agents agent uses MCP tools that need an OAuth login. Do I have to write my own job to refresh the tokens?**

No, Anthropic handles token refresh for you when the credentials come from a vault. A vault, in Claude Managed Agents (beta), holds stored OAuth credentials. If your agent's MCP tools require authentication, reference the vault by passing `vault_ids` when you create the session. The SDKs spell the field differently: `vaultIds` in Java, `vaultIDs` in PHP, `VaultIds` in C#, and `VaultIDs` in Go. You still create the vault and register the credentials in it yourself, which Anthropic's guide Authenticate with vaults explains.